Someone browsing a team's Agent Skills should be able to understand what each one does from its name. A Skill called `data`, `files` or `documents` defeats that because the label is overly generic. One called `tools`, `helper` or `utils` fails for a neighboring reason: it is vague. Even individually acceptable names cause trouble when they follow different patterns within one collection, for instance `writing-documentation` beside `process-pdfs`. Anthropic advises avoiding all three: generic names, vague names and inconsistent patterns.